**Q: Does the Claude API beta have specific error codes for things like IP ranges, regions, beta enrollment or timeouts?**

It does. The Claude API's Beta reference defines an error details object, a type with one fixed `error_code` string, for each of these six codes:

- `ip_not_in_allowed_range`, in `BetaIPNotInAllowedRangeErrorDetails`
- `organization_not_enrolled_in_beta`, in `BetaOrganizationNotEnrolledInBetaErrorDetails`
- `region_not_supported`, in `BetaRegionNotSupportedErrorDetails`
- `remote_sessions_not_enabled`, in `BetaRemoteSessionsNotEnabledErrorDetails`
- `request_body_timeout`, in `BetaRequestBodyTimeoutErrorDetails`
- `storage_in_use`, in `BetaStorageInUseErrorDetails`

The four topics you named map to `ip_not_in_allowed_range`, `region_not_supported`, `organization_not_enrolled_in_beta` and `request_body_timeout`. The other two codes are named for remote sessions and storage.